The launch checklist for a library cataloging service has one open item: connecting its Azure setup to the Claude API organization where each library is registered. The service uses Claude in Microsoft Foundry with a deployment hosted on Anthropic, and the registrations are user profiles, whose IDs attribute requests to end customers.

What gets linked is the organization that holds the Foundry resource, and the Anthropic account team handles it. The developer sends them two values: the Azure tenant ID of the Foundry resource, and the ID of the organization that creates the user profiles. Then the developer waits for the account team to confirm the link. Until the link exists, a request carrying one of those profile IDs returns a `400`. Deployments hosted on Azure instead require contacting the account team before sending IDs.